Where do spans go when the Claude API delivers them to an OpenTelemetry collector? For a telemetry destination (a beta organization resource), there are two cases. By default, traces land on the base `endpoint_url` with the path `/v1/traces` added. A collector that listens on another path has its own full URL registered, and the API posts there unchanged. Reading the `BetaTelemetryDestination` object tells which case applies: `traces.endpoint_url` contains that registered URL verbatim, or it is `null` when the default path is in use.